**Do I need to check user input before the settings file gets written, going by the plugin-dev example?**

Yes, always, according to the implementation notes of create-settings-command.md, the example command in the plugin-settings skill of Anthropic's plugin-dev toolkit. The notes say to validate user input before writing the `.claude/my-plugin.local.md` file and list four checks. Confirm that the mode is valid, which in this example means Strict, Standard or Lenient. Validate that numeric fields are actually numbers. Make sure that paths don't contain traversal attempts. Sanitize any free-text fields. All four checks come before the Write tool creates the file.